**Showing a terminal notice when a watched file changes**

To let a person at the terminal know that a watched file such as `.envrc` changed, a Claude Code hook can produce a short on-screen notification. The mechanism is the `systemMessage` field in the JSON output of a FileChanged hook. It appears briefly, and the display applies to interactive sessions. An SDK client shouldn't rely on it as a signal, since a FileChanged hook's `systemMessage` never reaches the SDK message stream.